The Enterprise Admin API key is the scoped credential that the Plugins API requires, and the Claude Enterprise organization's primary owner is the person who creates it. `GET` endpoints accept the `read:plugins` scope, while `POST` and `DELETE` endpoints accept `write:plugins`. Some endpoints accept other scopes as well.